Version 0.121.0 of `@anthropic-ai/sdk` is the threshold at which the TypeScript beta tool runner for the Claude API continues a paused turn on its own. On that release and later ones, code that inspects each streamed turn for truncated tool input should not treat a pause as truncation, and should leave the loop running so that the runner can resume. The `stop_reason` value to exempt is `pause_turn`.

```typescript
const message = await messageStream.finalMessage();
if (message.stop_reason === "pause_turn") continue; // runner resumes it from 0.121.0
```